Channel removal is mostly refused under Claude Tag read-only mode, which limits manual changes in claude.ai and Slack. People can remove a channel from Claude Tag only if it has a setting that stops the Claude Tag API from removing it. Deleting the channel in Slack is a separate action that remains allowed, and it removes the channel from Claude Tag as well. The Claude Tag API is in beta and restricted to Claude Enterprise organizations.